**Q: Writing an error handler for Claude Tag's Create Bundle Domain call. Is a 403 always the same error, or are there several to handle?**

There are several. The Claude API's beta endpoint `POST /v1/organizations/claude_tag/bundles/{bundle_id}/domains`, which adds a network rule (a Bundle Domain) to a Bundle, has five error codes with HTTP status 403:

- `api_key_scope_missing`
- `claude_tag_writes_not_enabled`
- `compliance_configuration_restricted`
- `organization_level_scoped_api_key_required`
- `remote_sessions_not_enabled`

Each one appears as the value of `error.details.error_code` in the response body, so that is the field your handler should inspect. Keep a fallback branch too, because the endpoint can also return the general HTTP errors of the Claude API.